An online chemistry tutoring app sends student questions to Claude Fable 5.2 (`claude-fable-5-2`). Every so often a request is declined, and the app, which was written on the assumption that an answer always arrives, shows the student an empty chat bubble.

Requests to Claude Fable 5.2 can meet classifier refusals, where a classifier declines the request. Claude Platform covers this under refusals and fallback, and the approach has two parts. First, the application handles the refusal as its own case. Second, it retries the request on another Claude model, which serves as the fallback.

For the tutoring app, that means adding a branch that recognizes when a Claude Fable 5.2 request was refused, then sending the student's question again to a different Claude model chosen ahead of time. The retry goes to another model, so the developer needs to decide which one plays that role.